The ingress/egress graph is one of three chart shapes fixed by `references/charts.md` in the claude-tag-oncall plugin for @Claude Tag, and it shows what flows in and out at a boundary. It is meant for traffic, bandwidth, saturation or cost questions. The reference lists four examples of a boundary: a region pair, a cluster edge, a load balancer and a third-party API.